**Two ID prefixes, one schedule: which is which?**

*Our Claude Managed Agents audit table has one column for both `depl_…` and `drun_…` values. Are these two spellings of the same object?*

They are different objects, so give them separate columns. In Claude Managed Agents (beta), a `depl_` ID identifies a scheduled deployment, which runs an agent on a recurring cron schedule. A `drun_` ID identifies a deployment run record. One such record is written per trigger attempt, whether scheduled or manual, so a single deployment accumulates many runs over time.

The prefix also tells you which path accepts the ID:

```
POST /v1/deployments/{deployment_id}/pause        # depl_ ID
GET  /v1/deployment_runs/{deployment_run_id}      # drun_ ID
```